**Suggesting a plugin to projects that depend on your package**

An operator can have Claude Code suggest a marketplace plugin after Claude reads a package manifest that declares a given dependency. Every rule pairs two regular expressions: `file` selects the manifest by path and `pattern` looks for the dependency in its contents. Up to 10 rules fit, with neither value exceeding 256 characters, and any manifest over 512 KB is not examined. Replace `<SDK_PACKAGE>` with the npm package name:

```json
"signals": {
  "manifestDeps": [
    { "file": "[/\\\\]package\\.json$", "pattern": "\"<SDK_PACKAGE>\"\\s*:" }
  ]
}
```

In the `relevance` block of `marketplace.json`, this signal is `manifestDeps`.